**Q: Casing question. For Claude's Rate Limits API, is it `rateLimits` or `RateLimits` in C#? My colleagues on TypeScript and PHP give me different answers.**

The casing depends on the language. C# uses capitalized names, and Go matches it:

```csharp
client.Organization.RateLimits
client.Organization.Workspaces.RateLimits
```

TypeScript uses camelCase properties:

```typescript
client.organization.rateLimits
client.organization.workspaces.rateLimits
```

PHP uses the same camelCase names with arrow access:

```php
$client->organization->rateLimits
$client->organization->workspaces->rateLimits
```

In every Anthropic SDK, the shorter path reaches the organization's rate limits and the path through workspaces reaches workspace rate limits. The Rate Limits API belongs to the Admin API, so the client needs Admin API credentials, such as a Console Admin API key, rather than a key scoped to a single workspace.